`Model`, `MaxTokens` and `Messages` are the three properties set on `MessageCreateParams` in a basic streaming request with the Claude API C# SDK. In the version below, the model is `claude-opus-5-6`, `MaxTokens` is 64000, and `Messages` holds a single `UserMessageParam` whose `Content` is "Write a haiku". The object is then passed to `client.Messages.CreateStreaming`.

```csharp
var parameters = new MessageCreateParams
{
    Model = "claude-opus-5-6",
    MaxTokens = 64000,
    Messages = [new UserMessageParam { Content = "Write a haiku" }]
};

Message message = await client.Messages.CreateStreaming(parameters).Aggregate();
```